List Deployments on Google Cloud (Anthropic managed) returns Managed Agents (beta) deployments from a `claude.googleapis.com` URL. The path contains the Google Cloud project, the `global` location and the workspace ID, and ends in `/invoke/v1/deployments`. Authentication uses a bearer token printed by `gcloud auth application-default print-access-token`, and the request also sends the `anthropic-version` and `anthropic-beta` headers.

```bash
curl https://claude.googleapis.com/v1/projects/$ANTHROPIC_GOOGLE_CLOUD_PROJECT/locations/global/workspaces/$ANTHROPIC_GOOGLE_CLOUD_WORKSPACE_ID/invoke/v1/deployments \
    -H 'anthropic-version: 2026-10-21' \
    -H 'anthropic-beta: managed-agents-2026-04-01' \
    -H "Authorization: Bearer $(gcloud auth application-default print-access-token)"
```